Five descriptive fields are common to uploaded and tool-generated files in the documented example of a Get chat messages response (Claude Compliance API, Claude Enterprise only): `id`, `filename`, `mime_type`, `size_bytes` and `md5`. An inventory that also wants a per-file timestamp finds `created_at` on the example's `files` entry, the user's upload. The example's `generated_files` entries, for files the assistant made through tool use, have no such field:

```json
{
  "id": "claude_file_01Qm7RzKdTgWnYbVx3HcLpE5",
  "filename": "requirements_tracker.xlsx",
  "mime_type": "application/vnd.openxmlformats-officedocument.spreadsheetml.sheet",
  "size_bytes": 18432,
  "md5": "5ccf4e7dd3bdfa729883d6764631ac60"
}
```